"I can see millions of tokens, but where are the dollars?" A developer at a wedding-planning app has pulled last month's Claude activity and finds nothing that the bookkeeper can enter in a ledger.

She queried the endpoint that counts volume. The Usage and Cost Analytics API (in beta) keeps volume and money on separate endpoints:

```text
GET /v1/organizations/analytics/usage   token counts and request counts
GET /v1/organizations/analytics/cost    cost in USD
```

The bookkeeper's figure comes from the cost endpoint, whose rows hold their metrics in `cost` instead of `usage`. The usage endpoint remains the right one for how many tokens or requests the app consumed. Both report historical data for the organization, and both break it down by dimensions that the caller chooses, such as model, workspace, API key, or the user or service account behind each request.